Bluefish, a plugin in the Claude marketplace, is described in its listing as supplying a signal that users can turn into marketing work inside Claude. The signal is Bluefish data on why a brand's visibility, favorability and accuracy moved. The listing names three outputs built from it: content briefs, campaign recommendations and executive reports. These can be benchmarked by channel, product line or audience.